# Zoom Meetings and Zoom Video SDK Compared for RTMS

Zoom Meetings and Zoom Video SDK both support RTMS, Zoom's WebSocket stream whose start and end are announced by webhook events. The RTMS webhooks reference in the partner-built Zoom plugin (anthropics/knowledge-work-plugins) shows that the two are configured differently.

| | Zoom Meetings | Zoom Video SDK |
|---|---|---|
| App type | General App | Video SDK App |
| Credentials | OAuth credentials | SDK Key/Secret |
| Start event | `meeting.rtms_started` | `session.rtms_started` |
| Stop event | `meeting.rtms_stopped` | `session.rtms_stopped` |
| Payload ID | `meeting_uuid` | `session_id` |

**Credentials.** Meetings, and webinars with them, run on a General App that holds OAuth credentials. Video SDK relies on an SDK Key and Secret in place of OAuth scopes.

**Event names.** Meeting events carry the prefix `meeting.`, while Video SDK events carry `session.`. To receive the Video SDK events, you open the Video SDK app's settings in Zoom Marketplace and add an Event Subscription for `session.rtms_started` and `session.rtms_stopped`.

**Payload ID.** The payload ID is the field that identifies what is being streamed. A meeting start payload holds `meeting_uuid`. A Video SDK start payload holds `session_id` instead:

```json
{
  "event": "session.rtms_started",
  "payload": {
    "account_id": "account_id",
    "object": {
      "session_id": "session_id",
      "rtms_stream_id": "stream_id",
      "server_urls": "wss://rtms-sjc1.zoom.us/...",
      "signature": "auth_signature"
    }
  }
}
```

A handler that serves both products therefore reads `meeting_uuid` when `meeting.rtms_started` arrives and `session_id` when `session.rtms_started` arrives.